The earnings-preview skill in Anthropic's anthropics/financial-services repository ends by producing a one-page earnings preview with six parts. It states the company, quarter and earnings date, then gives a table of consensus estimates. Key metrics to watch follow, ranked by importance. After them come the bull/base/bear scenario table and the catalyst checklist, which lists what will determine the stock's reaction. The final part is a trading setup covering recent stock performance and the implied move from options.